**Q: Would listeners in the Claude Agent SDK email agent demo lose archiving, starring or labels under the new UI state design?**

No. The undated UI state proposal leaves those members of the TypeScript `ListenerContext` in place and adds only `uiState`, an object with `get` and `set` for persistent UI data. The existing members are:

- `archiveEmail`, `starEmail`, `unstarEmail`, `markAsRead` and `markAsUnread`, each taking an `emailId` string
- `addLabel` and `removeLabel`, each taking `emailId` and `label`
- `callAgent`, which takes `AgentOptions` and returns `Promise<StructuredOutput>`
- `notify`, which takes a message string

All seven email operations return `Promise<void>`. With `uiState` added, a listener could star a message and also update stored state that a component displays. The addition is proposed, and its checklist item is unchecked.